Tomasz, a site reliability engineer, asks Claude Code to tidy some old log folders. He is used to approving prompts quickly, but this one carries wording he hasn't seen:

```text
This shell -c script runs rm and could not be checked
```

The message comes from Claude Code's critical-path check, which looks inside scripts passed with `-c` to `sh`, `bash`, `zsh`, or a similar POSIX shell. A command showing this message counts as a critical-path removal, the category for `rm` or `rmdir` commands aimed at protected directories such as the filesystem root, the home directory, or the working directory.

Tomasz should read the script before he approves it. What happens to a critical-path removal depends on the permission mode. In Manual mode (config value `default`) and in `acceptEdits` mode, Claude Code asks him to approve it.